**Creating a SOC 2 control matrix with Claude Cowork**

Claude Cowork in the Claude desktop app can write files directly to the user's folder. One use is a SOC 2 control matrix, a spreadsheet that maps each control to the documents supporting it, created as an Excel file to share with auditors. A sample prompt reads: "Create a spreadsheet in this folder mapping each SOC 2 control to the documents that support it. Include columns for control ID, description, evidence documents, and coverage status." Nothing needs to be copied from the conversation.